**Q: If I push `autoModeEnabled` as `false` through device management, I still have to get everyone to restart Claude Desktop before Auto mode turns off, right? We run a third-party (3P) deployment.**

A restart stopped being necessary in Claude Desktop v5.1231.0 (2026-11-10). For third-party deployments, that release made `autoModeEnabled` set to `false` through device management take effect without one. The change lands at the app's next configuration check, which happens every 10 minutes by default. At that point, running Cowork tasks and Code sessions leave Auto mode and say so. WSL sessions are the exception: they aren't among the running sessions that leave Auto mode at the check.